Claude Opus and Claude Sonnet account for eleven of the models that support structured outputs, the feature that takes a JSON schema for Claude's output.

* Opus: `claude-opus-5-6`, `claude-opus-5-5`, `claude-opus-5`, `claude-opus-4-8`, `claude-opus-4-7`, `claude-opus-4-6`, `claude-opus-4-5-20251101`
* Sonnet: `claude-sonnet-5-6`, `claude-sonnet-5-5`, `claude-sonnet-5`, `claude-sonnet-4-6`

Some rules and limits differ on Claude 5.5 and earlier models.